Every time Marcus, an indie developer on Claude Max, reaches his limit, Claude Code offers to continue on API credits, and he worries about accepting by accident. He would like the offer to stop appearing.

Pro, Max, and Ultra subscribers can opt out by logging in again from the terminal:

```
claude auth logout
claude auth login
```

During login, Marcus authenticates using only his plan credentials and avoids adding any Claude Console credentials. Claude Code then uses his plan instead of API credits and no longer prompts him to use API credits at his limits.

One more setting matters. Usage credits, which let a subscriber keep going past plan limits, can still be used by Claude Code if they are turned on. To use only his plan allocation, Marcus turns off usage credits in Settings > Usage.